# How to render assistant messages in a chat transcript with the TypeScript Agent SDK

Four groups of optional fields on `SDKAssistantMessage` affect what a transcript view should show.

**1. Remove replaced messages.** The `supersedes` field is a list of UUIDs of earlier messages that the new message replaces. Take those messages off the display when the new one arrives.

**2. Mark cut-off text.** With Agent SDK v0.3.214 or later, `aborted` is `true` if an interrupt or abort truncated the message before the stream completed. Such a message has no `stop_reason`, and its content may stop in the middle of a word. Messages that completed normally omit the field.

**3. Show the time, but don't sort by it.** The `timestamp` field is an ISO 8601 time for when the content finished generating. It comes from the clock of the machine that produced the message, which makes it suitable for display only. When it is missing, use the time you received the message. A single API turn can yield several assistant messages with the same `message.id`, and each has its own `timestamp`.

**4. Notice continued turns.** Under certain conditions, Claude Code sets `user_message_uuid` and `user_message_uuids` on the first assistant message of a turn. If the turn continues one that a restart interrupted, the assistant messages with those fields also have `resume_reason`.

```typescript
import type { SDKMessage } from "@anthropic-ai/claude-agent-sdk";

const rows = new Map<string, unknown>();

function render(message: SDKMessage) {
  if (message.type !== "assistant") return;
  for (const oldId of message.supersedes ?? []) rows.delete(oldId);
  rows.set(message.uuid, {
    content: message.message.content,
    cutOff: message.aborted === true,
    shownTime: message.timestamp ?? new Date().toISOString(),
    resumeReason: message.resume_reason,
  });
}
```

The map is keyed by `uuid` because `message.id` can repeat within a turn, and no step sorts on `shownTime`.